**Four error codes for code execution tool results in the Claude beta Messages API**

Code that handles code execution tool result errors from the Claude beta Messages API has four codes to tell apart. One is `"execution_time_exceeded"`, another is `"too_many_requests"`, and the remaining two are `"unavailable"` and `"invalid_tool_input"`. The type that gathers these four strings is called `BetaCodeExecutionToolResultErrorCode`.

```
"invalid_tool_input"
"unavailable"
"too_many_requests"
"execution_time_exceeded"
```